Connectors are the means by which Claude, Anthropic's AI collaborator, links to outside tools, databases and applications. Anthropic's Claude product overview page says that Claude connects with many such services through connectors, and it gives the reason as letting Claude do more relevant work. Anyone who wants to know whether a particular service is supported is directed to the Connectors page, which shows what is available.